Pull requests govern every server, queue and DNS record at a car-sharing company. The exception is its Claude setup, where workspaces, service accounts and agents are created by a folder of one-off shell scripts that nobody reviews.

Anthropic's Terraform provider brings those resources into the same workflow. It launched in beta on December 3, 2026, to manage Claude Platform resources as code. The team installs it from the Terraform Registry with the source address `anthropics/anthropic`.

At launch the provider covered two groups. Organization resources included workspaces, service accounts, Workload Identity Federation issuers, and federation rules. Claude Managed Agents resources included agents, environments, vaults, and skills. The scripts that create workspaces and service accounts map to the first group, and the ones that create agents map to the second.